Guests at a wedding sign a digital guestbook, often in several lines. Before the couple sees the book, the app's developer checks all entries in one Claude API prompt by gluing them together with blank lines. In that block of text it is unclear where one entry ends, and no entry has a label that a verdict could point to.

Batch moderation, which means assessing several messages in one prompt, solves this by wrapping each message in an XML-like tag whose ID is the message's index. In Python:

```python
messages_str = "\n".join(
    [f"<message id={idx}>{msg}</message>" for idx, msg in enumerate(messages)]
)
```

The result then goes inside `<messages>` tags in the prompt sent to `claude-haiku-4-5-20251001`:

```python
messages_block = f"""Messages:
<messages>
{messages_str}
</messages>"""
```

The prompt asks Claude to name each flagged entry by that `id`, which matches its position in the batch.